A sign-in flow that sends you to a browser to log in can't be completed inside a Claude Code cloud session. Workflows that depend on such a step on your own machine won't work the same way once they move to a cloud environment. This is the reason interactive authentication is unsupported in cloud sessions, with AWS SSO as the typical example of a method that is unavailable.